Whether a revised code-review prompt actually helped is answered by measurement. Run each version on part of your evals or test cases, and check whether recall (real bugs reported) or F1 score (recall and precision combined) went up before revising again. This loop is the recommended way to validate prompt changes in a review harness built on Claude Opus 4.8, whose measured recall can fall under instructions like "only report high-severity issues."